# Decision guide: which kind of analysis does policy-diff produce?

The `policy-diff` skill, part of the regulatory-legal plugin in Anthropic's claude-for-legal repository, checks a regulatory change against a company's policies. Its output depends on the type of regulatory input and on what the comparison finds. Two questions settle the branch.

**1. Is the input an ANPR (advance notice of proposed rulemaking) or an RFI (request for information)?**

If so, the pre-rule branch applies. These documents impose no requirements, which leaves nothing to diff against. Claude is told to skip the full gap-closure diff and to write no per-requirement "no gap" rows. The product is a *pre-positioning analysis*, one paragraph on future exposure and the policies it would touch. It names the policies likely to need change once a final rule issues (not today), flags any issue areas that intersect with the company's practice enough to warrant a comment letter, and records the comment deadline and the team's comment-decision owner from the plugin's CLAUDE.md config.

**2. For a final rule or an NPRM (notice of proposed rulemaking), does any requirement show a gap against the target policy?**

- **No gap on any requirement:** the negative-finding branch compresses the result to one short paragraph. It says that the policy already covers the matter, names the policies the regulation actually touches, advises rerunning `/regulatory-legal:policy-diff` against those, and says when to review again. In the skill's words, "A negative finding against the wrong target policy is a routing problem, not a compliance analysis."
- **At least one gap:** the gap branch applies, and Claude writes the full per-requirement analysis. The detailed format is reserved for this case.